# Self-test: true or false on Compliance API lookups

Decide whether each statement about Anthropic's Compliance API holds, then read the answer beneath it.

**1. A project file keeps one ID for its whole life.**
False for `claude_proj_file_...` IDs. Each save assigns the file a new ID. An ID recorded before the latest save usually returns 404 `not_found_error` with `No file is found with the provided id.`, even though the file is still there. Call `GET /v1/compliance/apps/projects/{project_id}/attachments` to get the current ID.

**2. After a file is deleted, the API retains no trace of it.**
False. The content is gone, but the file's activity records stay in the Activity Feed for the 6-year retention window.

**3. Those activity records let you recover the deleted file's content.**
False. What remains in the feed is the record of activity. The content itself cannot be retrieved once the file is deleted.

**4. An API key is the credential for every Compliance API request.**
False. Reading a flagged message takes an access token for flagged messages. Claude Platform on AWS and Claude Models on Google Cloud (Anthropic managed) rely on the platform's own credentials.

**5. For requests that do use a key, the header and the prefix are the first things to check after a bare `Not found`.**
True. The key belongs in the `x-api-key` header, and it should begin with `sk-ant-api01-` (Compliance Access Key) or `sk-ant-admin01-` (Console Admin API key).

**6. If the header and key are right, and one path returns `Not found` while the rest succeed, the path deserves a look.**
True. Check that path against the Compliance API reference.